To identify a Claude Platform on AWS workspace, Claude Desktop on 3P needs an AWS region like `us-west-2` and an ID beginning with `wrkspc_`, no matter how it authenticates. The region determines the address that the app calls, not where inference runs. In the configuration window, the region goes in **Workspace region** and the ID in **Workspace ID**. The matching configuration keys are `inferenceAnthropicAwsRegion` for the region and `inferenceAnthropicAwsWorkspaceId` for the ID.